# How to fetch every page of federation issuers with curl

These steps retrieve the federation issuers in your organization through the Claude API's List Federation Issuers endpoint, `GET /v1/organizations/federation_issuers`.

**Step 1: Get a token.** The endpoint needs an OAuth access token with the `org:admin` scope. You can get one in two ways: run `ant auth login --scope org:admin`, or obtain it through a workload identity federation rule.

**Step 2: Make the first request.** The reference call looks like this:

```bash
curl https://api.anthropic.com/v1/organizations/federation_issuers \
    -H 'anthropic-version: 2026-10-21' \
    -H "Authorization: Bearer $ANTHROPIC_API_KEY"
```

The `anthropic-version` header is optional. Despite the variable's name, the bearer value has to be the OAuth token from step 1, because Admin API keys are not accepted here.

**Step 3: Choose a page size.** Without a `limit` query parameter, the page size is 20. You may set `limit` to any number from 1 to 100.

**Step 4: Follow the cursor.** Read `next_page` from the response. If it holds a string, send that string back unchanged as the `page` query parameter:

```bash
curl -G https://api.anthropic.com/v1/organizations/federation_issuers \
    --data-urlencode "limit=100" \
    --data-urlencode "page=$NEXT_PAGE" \
    -H 'anthropic-version: 2026-10-21' \
    -H "Authorization: Bearer $ANTHROPIC_API_KEY"
```

Here `$NEXT_PAGE` is a shell variable holding the cursor from the previous response. The cursor is opaque, so pass it along without parsing or building it yourself. Repeat step 4 until `next_page` comes back null, which means there are no more results.